**`IZoomVideoSDKLiveTranscriptionHelper`**

`IZoomVideoSDKLiveTranscriptionHelper` is the Zoom Video SDK object through which the partner-built Zoom plugin's Windows example, in Anthropic's knowledge-work-plugins repository, starts and stops live transcription. A pointer to it comes from `m_sdk->getLiveTranscriptionHelper()`, and the start attempt fails if that pointer is null. The example next checks `canStartLiveTranscription()` and only then starts, counting `ZoomVideoSDKErrors_Success` as success. Stopping uses the helper's `stopLiveTranscription()`.

```cpp
if (!m_helper->canStartLiveTranscription()) {
    std::cout << "Cannot start transcription" << std::endl;
    return false;
}

ZoomVideoSDKErrors err = m_helper->startLiveTranscription();
```